A warehouse-dispatch team runs its agent on Claude Sonnet 5. They want to tell it mid-shift that a loading dock has closed, as an instruction from the system that persists through the rest of the session.

In Claude Managed Agents (beta, header `managed-agents-2026-04-01`), that job belongs to the `system.message` event, which appends system-level context for the current turn and later ones. The team's model choice is the obstacle, because Claude Sonnet 5 does not support it.

These models do support `system.message`:

- Claude Fable 5.2, Claude Fable 5.1 and Claude Fable 5
- Claude Mythos 5.2, Claude Mythos 5.1 and Claude Mythos 5
- Claude Opus 4.8 and later
- Claude Sonnet 5.5 and later
- Claude Haiku 5.5

To send these events, the team needs an agent whose primary model is on that list. Staying in the Sonnet line means moving to Claude Sonnet 5.5 or later.